**First running result: no output allowed in the block**

The first running result of an async tool call on the Claude API is not a place for output. So when Claude's response was left out of `messages`, the last `user` message holds that block, and more running output arrives, the block stays unchanged. The new output waits for the call's final result. An application that wants it delivered earlier resends the request and, after Claude's response, sends the output as a late result.